**Q: Is there a short checklist to apply to every probe while I search Claude model and effort combinations for the cheapest one that passes my eval?**

Yes. In an eval-driven cost walk, where each cell is one Claude model at one effort level, four rules apply to every probe:

1. Read a single run as pass/fail evidence against your quality floor, never as a ranking.
2. Before crediting a step to higher effort, confirm the dial is alive, meaning realized thinking tokens actually changed.
3. Treat cost readings as cache-cold, and either warm each cell or annotate the reading.
4. State the cell's billing basis, since a harness ledger may count cache reads and writes differently from API billing.